The Recording Events table in the Zoom plugin's webhooks reference (Anthropic's knowledge-work-plugins repository) lists eight Zoom webhook events. `recording.started` fires when cloud recording begins, `recording.stopped` when it is paused/stopped, `recording.paused` when it is paused, and `recording.resumed` when it resumes. `recording.completed` means the recording is processed and available. `recording.trashed` means it moved to trash, `recording.deleted` that it was permanently deleted, and `recording.recovered` that it was restored from trash.